Ten earlier model IDs share one replacement on the Claude API. Three belong to Sonnet models: `claude-sonnet-5-6`, `claude-sonnet-5-5` and `claude-sonnet-5`. Seven belong to Opus models: `claude-opus-4-1`, `claude-opus-4-5`, `claude-opus-4-6`, `claude-opus-4-7`, `claude-opus-4-8`, `claude-opus-5` and `claude-opus-5-5`. To run on Claude Opus 5.6, a developer puts `claude-opus-5-6` where any of them stood. The rest of each Messages API request deserves a review as well, because Claude Opus 5.6 can answer a previously working request with a 400 error if the ID is the only edit.